The audit log file exported by an organization that runs Claude Desktop on a third-party provider (3P), managed from the Enterprise Admin Console, is not a complete record of administrator activity. It leaves out some administrator changes, including new API keys and saves of the Claude Desktop configuration and permission policies. The Activity Feed of the Compliance API records these changes, but it starts doing so only when the Primary Owner turns on the Compliance API switch.